**Decision guide: logging a corporate event in the catalyst calendar**

A company in coverage has news coming. The `catalyst-calendar` skill, found in the equity-research plugin of Anthropic's anthropics/financial-services repository on GitHub, provides a table for tracking such catalysts (events that could move a stock). These questions fill in one row.

**Is it a corporate event?** The skill treats it as one if it is any of the following:
- a product launch or announcement
- an FDA approval or regulatory decision
- a contract renewal or expiration
- an M&A milestone, such as a close date or regulatory approval
- a management transition
- an insider trading window, such as a lockup expiration

When the event matches, the Type column reads Corp. The other values for that column are Earnings, Industry and Macro.

**When is it, what is it, and whom does it affect?** The answers go in the first three columns: Date, Event and Company/Sector.

**How much could it matter?** The Impact column takes H, M or L. The skill also color-codes by impact level, with red for high impact, yellow for moderate and green for routine.

**Where does the team stand?** Our Positioning accepts Long, Short or Neutral.

**Is there anything else to record?** Notes is the seventh and last column.

**Has the event already happened?** Past catalysts are archived along with the actual outcome. The skill gives its reason for this practice: an archive of outcomes builds pattern recognition over time.